A platform engineer added a new setting to his copy of Anthropic's Long-Horizon Coding Agent Demo. It worked at launch, then vanished after the next update with no error message.

ONBOARDING.md in the archived repository anthropics/riv2025-long-horizon-coding-agent-demo warns about exactly this. The following command replaces all environment variables on the AWS Bedrock AgentCore runtime, the container runtime that hosts the agent:

```bash
make update-runtime-env
```

Any variable that is missing from that Makefile target is silently wiped. The guide records that this caused a cascade of failures, issues #5–#13, in which `CLAUDE_CODE_USE_BEDROCK=1` was wiped repeatedly.

The fix is in the Makefile. The guide says to always add new variables to both the `launch` target and the `update-runtime-env` target. The engineer adds his variable to `update-runtime-env`, confirms that it is still in `launch`, and runs the update again.